**I'm building a chatbot for Zoom Team Chat and have to tell my code which bot it's targeting. My understanding is that the identifier only turns up once the app is set up. Is that true, and what's the variable called?**

That matches what the Zoom plugin documents. The variable is `ZOOM_BOT_JID`, and the plugin's Team Chat environment variable reference, in Anthropic's knowledge-work-plugins repository, defines it as the target bot identifier. The reference says to find it in the Team Chat app/chatbot configuration after setup. As for when it is needed, the key is listed as required for chatbot flows, so your project is the case it covers. It sits among the standard `.env` keys for a Team Chat app.